One run without the attestation is not enough to close its stand-in record; the Compliance API's Security posture endpoint has to omit it on two runs in a row. An unread organization or a `not_evaluated` status in between leaves the tally exactly where it was, adding nothing and restarting nothing. If the attestation comes back after closing, the same record is reopened. These rules govern the row 10 placeholder of the daily Security posture check, kept for an attestation that has no matching stored activity.